**How to shape an agent with the "correct trace," as Ramp describes it**

A trace is the record of the steps an agent takes on a task. Ramp CTO Rahul Sengottuvelu, speaking with Anthropic's Boris Cherny in an Office Hours conversation, said Ramp tries to focus more on individual traces than on aggregate benchmarks, although benchmarks give a lot of information across models. His method can be laid out in steps.

1. **State the task declaratively.** Sengottuvelu said prompts must say what needs to get done, not how to do it. His examples were "implement this feature," "fix this bug" and "help this person out." Ramp aims for a default he called the "iPhone experience": open it, find a text box, type the goal.
2. **Work out the correct trace.** Decide what the agent must do. In his illustration, it first queries one source, then queries other sources and reads the code in certain repos.
3. **Ask why the real trace diverged.** The question is which command the model should have run in that scenario and why it did not get there. The cause might be a context issue, or the agent might lack access to the right tool.
4. **Close the gap by adding capability.** For a shortcoming in the model or in its harness (the scaffolding around it), Ramp tries to supply more tools, context and agency, so that the agent can be handed an exception or a customer complaint almost as a coworker would be. Sengottuvelu said the trace can be shaped purely through prompts, tools and skills.
5. **Ship and wait.** Because he sees model capabilities rising exponentially, Sengottuvelu argued that a team whose workflow does not work yet should trust that it will get there, ship it and wait.